Four teams at a warehouse-automation company call Claude, and each works in a different language: C# for the operator console, Go for the request proxy, Java for inventory and Rust for the routing service. All four want to read their allowed Claude throughput from code.

The Rate Limits API gives them that, with one SDK entry point for the organization's limits and another for workspace limits.

C# and Go share the same capitalized names: `client.Organization.RateLimits` and `client.Organization.Workspaces.RateLimits`.

Java reaches the endpoints through method calls: `client.organization().rateLimits()` and `client.organization().workspaces().rateLimits()`.

Rust also chains method calls, with an underscore in the last one: `client.organization().rate_limits()` and `client.organization().workspaces().rate_limits()`.

Whichever language a team uses, the calls need Admin API credentials: a Console Admin API key, an access token with the `org:admin` scope, or a personal or service account key scoped to the organization. Keys scoped to one workspace don't work.